**Questions and answers: running the commerce-agents merchant agent on different runtimes**

The merchant agent in anthropics/commerce-agents stages each write as a proposal and performs it only through `apply_change`. Several details depend on where it is deployed.

*Why is every apply held on my hosted agent?*
In the hosted manifest, approval comes from `always_ask` on `apply_change`, and the MCP server's config has to set `require_host_approval=False`. The server's `default_config` includes that setting. A custom config that omits it causes every apply to be held.

*What approves changes elsewhere?*
The portal example uses the `/changes/{change_id}/apply` route in `examples/demo_common/merchant.py`. The Agent SDK runtime uses `MerchantToolset.host_approve`, and `merchant-agent/runtime-agent-sdk/main.py` prompts for it change by change.

*Why does the hosted agent call `present_change_preview` itself?*
By default `stage_shows_preview` (`merchant_agent/config.py`) is on and staging emits the `change_preview` card. The MCP server disables it, since events from its executor never reach the operator. `present_change_preview` fills that gap and can redisplay an earlier change. The card does not count as approval.

*What does analysis look like on each runtime?*
Turning on `enable_analysis`, which defaults to off, registers the `run_analysis` delegate from `build_analysis_delegate`. It holds submit and progress tools and the `ANALYSIS_READ_TOOLS`, plus a query tool if the backend implements `MerchantBackend.execute_analysis_query`. No staging tool is included. The Agent SDK meets the same contract with a subagent from `build_analysis_agent` (`merchant_agent_sdk/agent.py`) whose tools are exactly the read tools.

*Is the sandbox available on every platform?*
No. `analysis_use_code_execution`, which mounts the hosted sandbox, is limited to the Anthropic API, including a Foundry deployment hosted on Anthropic. The query method has no such limit.